Two fields with similar names confused the intern at a board-game publisher. He was defining an agent to reformat rulebooks and could not tell where a rule for everything belonged and where a rule for one tool belonged.

In Claude Managed Agents (beta), the built-in toolset is the `agent_toolset_20260401` entry in an agent's `tools` array, and it is configured in two layers. `default_config` is a single object holding the defaults for the whole toolset. `configs` is an array of exceptions, and every item in it names one tool.

```json
{
  "type": "agent_toolset_20260401",
  "default_config": { "enabled": true, "permission_policy": { "type": "auto" } },
  "configs": [
    { "name": "web_fetch", "enabled": false },
    { "name": "web_search", "enabled": false }
  ]
}
```

Read from the top, this says that tools are on under the `auto` policy, where a call can pause for approval, except for the two web tools. The entry goes to `POST /v1/agents` with the header `anthropic-beta: managed-agents-2026-04-01`.